**Steps that rely on files, not chat history**

Any one step of this protocol workflow is intended to run on its own, with nothing carried over from earlier conversation. Its input comes solely from saved progress files called waypoints, and one execution is meant to yield its complete output. Anthropic's clinical-trial-protocol skill, in the anthropics/healthcare GitHub repository, sets these design goals for every subskill (its per-step instruction files) under the heading Step Independence.